Simpler plumbing is the reason that one Anthropic workshop with MCP in its title uses uploaded CSVs in the Claude Managed Agents (CMA) sandbox for its data. It still presents MCP as the pattern for data access in production and says the lesson is the same either way. The exercise itself is to break an inventory agent into Skills, code execution and a single well-placed subagent, checking eval results after each change for tasks that flip. That agent is StockPilot, from Code with Claude 2026.